**An approval prompt where a failure was expected**

While testing a new profile for Claude Desktop on third-party (3P), a systems administrator named Hana asks Claude to run a shell command that reads a file outside the project folder. She expects an error, but Code, the embedded Claude Code interface, asks for her approval.

Hana limits reads with the Claude Desktop key `blockReadsOutsideWorkingDirectories`, and her Claude Code managed settings set `parentSettingsBehavior` to `"merge"` so that both policies apply. Her Claude Code policy also contains `sandbox.filesystem.allowManagedReadPathsOnly`. Under `"merge"`, that key weakens the block by limiting it to Claude's file tools. A shell command that Claude Code recognizes as reading outside the working directories then needs approval instead of failing.

Because Hana relies on the block, she removes `sandbox.filesystem.allowManagedReadPathsOnly` from her Claude Code policy. `allowManagedPermissionRulesOnly` also weakens the block under `"merge"` and should stay out too.